**Q: Am I right that the first questions in the ai-governance-legal setup don't switch features on or off, and just change how it behaves?**

That matches how the skill describes them. The cold-start interview of the ai-governance-legal plugin, part of Anthropic's claude-for-legal repository on GitHub, begins with Part 0, titled "Who's using this, and what's connected." Part 0 comes before any of the AI governance specifics. The cold-start-interview skill says that these questions "shape how the plugin works, not what it can do." The role question is an example: your answer changes the header on each output and how results are framed, while non-lawyers are told they can still use every feature.